A hospital network's training department wants the same four coordinators to handle Claude's setup in five Slack channels. Aisha, the Owner, is about to add four names five times over.

Claude Tag channel managers, available on the Enterprise plan, can be added as people or as groups. People added individually through **Add managers** join the channel's default group. A group picked there comes from `claude.ai/admin-settings/groups`, and one group can manage several channels. Aisha puts the coordinators in one group and selects it on each channel's page.

She has one more check. Adding a group changes nobody's access level, and the channel manager role works only for members on the **Custom roles** level, so she makes sure each coordinator is on that level.